**`parse()` and `stream()` with a Pydantic model**

`parse()` and `stream()` in the Anthropic Python SDK (v1.0 and later) accept a Pydantic model as `output_format` for structured outputs. Such calls need no change and no beta header, because the SDK sends the model as `output_config`. A schema dictionary is treated differently: `output_format={...}` raises a `TypeError`, and the dictionary belongs in `output_config`.

```python
# ContactInfo is a Pydantic model
response = client.messages.parse(
    model="claude-opus-5-6",
    max_tokens=1024,
    messages=[{"role": "user", "content": "Extract the name and email: John Smith (john@example.com)"}],
    output_format=ContactInfo,
)
```